**Removing every plugin from a Claude Tag Bundle, by client**

Taking all plugins off a Bundle means sending your client's form of an empty list as the plugin IDs:

```text
JSON: []
Go:   []string{}
Java: List.of()
CLI:  --plugin-id '[]'
```

Go passes its value in `PluginIDs`, Java uses `pluginIds`, and raw JSON uses `plugin_ids`. The request that carries the value is Update Bundle Plugins, from the Claude Tag API beta for Claude Enterprise organizations only.